Support tickets for Gabriel's webinar app keep saying only "the button didn't work." He wants to log a specific cause for each failed call so that he can tell a permissions problem from a timeout.

The Zoom Video SDK for Web defines an `ErrorTypes` union with seven values. The API reference in the Zoom plugin's video-sdk skill (anthropics/knowledge-work-plugins) gives it as follows:

```typescript
type ErrorTypes = 
 | 'INVALID_OPERATION'      // Duplicated operation
 | 'INTERNAL_ERROR'         // Service unavailable
 | 'OPERATION_TIMEOUT'      // Timed out
 | 'INSUFFICIENT_PRIVILEGES' // Need host/manager
 | 'IMPROPER_MEETING_STATE' // Not in meeting
 | 'INVALID_PARAMETERS'     // Wrong params
 | 'OPERATION_LOCKED';      // Property locked
```

Gabriel can read his logs against these meanings. `INSUFFICIENT_PRIVILEGES` says the action needs a host or manager, and `IMPROPER_MEETING_STATE` says the caller is not in a meeting. `INVALID_OPERATION` marks a duplicated operation, whereas wrong parameters produce `INVALID_PARAMETERS`. `INTERNAL_ERROR` means the service is unavailable, `OPERATION_TIMEOUT` means the operation timed out, and `OPERATION_LOCKED` means a property is locked.